`CreateWebhook`, `ListWebhooks`, `GetWebhook`, `UpdateWebhook` and `DeleteWebhook` are the AWS IAM actions for creating, listing, reading, changing and removing Claude Managed Agents webhooks on Claude Platform on AWS. Each one authorizes a single route:

| IAM action | Route |
| --- | --- |
| `CreateWebhook` | `POST /v1/webhooks` |
| `ListWebhooks` | `GET /v1/webhooks` |
| `GetWebhook` | `GET /v1/webhooks/{id}` |
| `UpdateWebhook` | `POST /v1/webhooks/{id}` |
| `DeleteWebhook` | `DELETE /v1/webhooks/{id}` |

The platform's mapping of routes to IAM actions contains no archive route for webhooks, although environments, vaults and memory stores each have one.